**Direct Claude access for an MCP server: what it requires**

Direct access is the alternative to sampling for a Model Context Protocol (MCP) server that needs Claude. Sampling means asking the connected MCP client to call Claude, while direct access means that the server makes the call itself. Direct access does work, but it adds significant complexity. The server needs an API key of its own, has to handle authentication, has to manage costs, and has to implement all of the Claude integration code.